**What does the advanced-workflows reference in plugin-dev's command-development skill actually cover?**

It covers multi-step Claude Code slash command sequences and patterns for composing commands. The file, `advanced-workflows.md`, is one of the reference files of the command-development skill, which belongs to the plugin-dev plugin in Anthropic's `claude-plugins-official` GitHub repository. It describes advanced workflows as doing three things: combining multiple commands, coordinating state across invocations, and creating sophisticated automation sequences. The idea behind its patterns is that complex functionality can be built from simple command building blocks. The file's path in the repository is `plugins/plugin-dev/skills/command-development/references/advanced-workflows.md`.